# Decision guide: new workspace, existing workspace or new bucket?

Customer-owned storage in Enterprise Frontier Safeguards (EFS, beta) stores a workspace's Sealed Safety Data in a bucket in your cloud account. This guide covers Amazon S3 buckets managed through the Claude Admin API.

**You are starting a new workspace.** Put the `inference_data_privacy` settings in the Create Workspace request (`inferenceDataPrivacy` in Java and PHP, `InferenceDataPrivacy` in C# and Go). The workspace runs on EFS even in an organization with Legacy Zero Data Retention (ZDR), but the attach remains delayed.

**An existing Legacy ZDR workspace needs its first bucket.** Attach the bucket by updating the workspace. On Claude Platform, Anthropic keeps no more of that workspace's data than Legacy ZDR would while the change is pending.

**Every future workspace should use your storage.** Set a policy for new workspaces. It can require customer-owned storage wherever a new workspace keeps Sealed Safety Data.

**The bucket already serves another workspace.** New objects in a shared bucket can't show that this workspace's change took effect. Ask your Anthropic account team before real traffic begins. In any setup, contact the team if nothing new has appeared under `slab/` or `safeguards-data/slab/` 4 hours after the change.

**You are switching buckets or leaving EFS.** Neither move is instant. After a move between two S3 buckets in one save or request, the old bucket can go on receiving new Sealed Safety Data for a while, so retain it along with Anthropic's access. That move alone doesn't send new data to Anthropic-managed storage.